Ousmane writes software for an online music school, and he wants his Windows app to react the moment a pupil's camera comes on or goes off. He needs some way for Zoom to tell his code that something changed.

In the Zoom Video SDK for Windows, event-driven features work through a delegate, a class of callbacks that derives from `IZoomVideoSDKDelegate`. Ousmane implements that class, overriding callbacks such as `onUserVideoStatusChanged`, one of more than 80. He registers it with `addListener`, and events then arrive automatically. The Zoom plugin's guide in anthropics/knowledge-work-plugins shows the steps:

```cpp
class MyDelegate : public IZoomVideoSDKDelegate {
    void onUserVideoStatusChanged(...) override {
        // React to video status changes
    }
    // ... all 80+ callbacks
};

sdk->addListener(new MyDelegate());
```

His reaction to camera changes goes inside that overridden method.